**`system_:` is the Ruby keyword for an agent's system prompt**

`system_:` passes the system prompt in Ruby code for Claude Managed Agents. The underscore at the end is part of the name. The Anthropic Ruby SDK adds it so that the parameter does not shadow `Kernel#system`, a method that Ruby itself defines. This spelling applies throughout Managed Agents code, including an update of an existing agent:

```ruby
# agent: returned earlier by client.beta.agents.create
updated_agent = client.beta.agents.update(
  agent.id,
  version: agent.version,
  system_: "You are a helpful coding agent. Always write tests."
)
```